Security posture attestations are records of how an organization stands on a security control. People in the organization make them on the Security posture page in claude.ai. For each control, Anthropic stores the latest attestation, and it splits that attestation into two parts. One part is the fields, which hold details such as the control, the value and the time of attesting. The other part is the comment, which is a written answer saved with the attestation.